A community radio station automates its weekly programming grid. The developer has two worries about the stronger model that the fast scheduler consults: it might be asked too often, and each answer might run too long.

The advisor tool on the Messages API (beta, header `advisor-tool-2026-03-01`) has one integer cap for each worry. `max_uses` limits how many times the executor (the scheduler) can call the advisor in a turn, and it is unlimited by default. `max_tokens` limits the advisor's output per call; its minimum is 1024 and its default is the advisor model's output cap.

```json
{
  "type": "advisor_20260301",
  "name": "advisor",
  "model": "claude-opus-5-6",
  "max_uses": 2,
  "max_tokens": 2048
}
```

One exception applies: when a turn is resumed with a resumption token, `max_uses` counts per request instead. Managed Agents, which configure `advisor` in the agent's `multiagent` block, offer neither option.